**Showing different text in place of Claude's streamed reply**

To change how a batch of assistant text looks on screen in Claude Code, a MessageDisplay hook returns JSON containing the substitute text. The response is a `hookSpecificOutput` object with `hookEventName` set to `"MessageDisplay"`, and the substitute goes in `displayContent`. Leaving that field out keeps the incoming `delta` (the newly completed lines) as it was. This `jq` command removes bold markers and returns the result:

```bash
jq '{hookSpecificOutput: {hookEventName: "MessageDisplay", displayContent: (.delta | gsub("\\*\\*"; ""))}}'
```